CreateAgent, CreateSession and SendEvents are the three calls, in that order, that start a flow in the Claude Managed Agents beta.

```
POST /v1/agents                          CreateAgent
POST /v1/sessions                        CreateSession
POST /v1/sessions/{session_id}/events    SendEvents
```

CreateAgent saves an agent configuration and comes first, because sessions require a pre-created agent. CreateSession then opens a session that refers to that agent. SendEvents delivers a user message to the session as an event. Each request carries an `anthropic-version` header, an API key and `anthropic-beta: managed-agents-2026-04-01`.